Before Zoom issues tokens in a PKCE (Proof Key for Code Exchange) flow, it wants proof that the app holds the secret behind the stored `code_challenge`. The app supplies that proof by submitting its original `code_verifier` beside the authorization code, in the parameter `code`. Zoom tests whether `SHA256(code_verifier)` matches the challenge it saved earlier and returns tokens if it does. The Zoom plugin's PKCE guide, in Anthropic's anthropics/knowledge-work-plugins repository, shows this exchange as a `POST /oauth/token` request.